**Creating, editing and logging time on YouTrack issues with Claude**

New work in YouTrack can be created by Claude with `create_issue`, or as a draft with `create_draft_issue`. For issues that already exist, `update_issue` makes changes, `add_issue_comment` adds a comment, `change_issue_assignee` changes who is assigned, `link_issues` links issues and `manage_issue_tags` handles tags. Logging time has its own tool, `log_work`. All eight belong to the YouTrack plugin in the Claude marketplace.